**Q: I'm hesitant to run `/claude-api managed-agents-secure`. Won't it rewrite my agent's configuration to lock it down?**

It won't, because the check is read-only. The `managed-agents-secure` subcommand compares an agent's settings with Anthropic's guide "Secure your Managed Agents deployment" and leaves those settings as they are.

```text
/claude-api managed-agents-secure
```

It applies to Claude Managed Agents, the beta surface where Anthropic hosts stateful agents and their tool execution. The subcommand is part of the `claude-api` skill bundled with Claude Code, so Claude Code is the place to run it.